State, memory, permissions and scheduled execution are the four areas of production infrastructure that Anthropic supplies for agents hosted in the cloud, and it pairs them with a harness that Anthropic itself manages. Developers reach this combination through a set of composable APIs, whether they are building a simple single-task runner or a complex pipeline of several agents. That API suite, meant for building and deploying agents at scale, is Claude Managed Agents.